Needing advanced reasoning ability and fast response time together was a particular challenge for one visual AI workspace. Its team balanced the two by assigning real-time interactions, where speed and cost are key, to Claude 3 Haiku, and much of the core reasoning to Claude 3.5 Sonnet. Engineering lead Mike Chu said Haiku was triggered for quick suggestions immediately after Sonnet generated an answer. This arrangement was the dual-model architecture of Cove.